**More space for a dashboard without losing the Claude message box**

A dashboard or document from a connected service can need more space than it gets in a Claude conversation. It can be enlarged while the message box remains visible, so questions to Claude can continue alongside the work. This depends on what the developer built: the control is the full-screen button, and it is available if the interactive connector's app includes one.